Silent invalidators are changes that break Claude API prompt caching without any notice. They exist because caching is a prefix match, where one changed byte invalidates all later content. Three architectural concerns follow from that rule: keeping the system prompt frozen, keeping the order of tools deterministic, and choosing where volatile content goes. Typical culprits are `Date.now()` or a UUID in the system prompt, non-deterministic key ordering, and a tool set that varies between requests.